**Listing Bedrock sessions in particular states**

A Managed Agents session on Amazon Bedrock has one of four statuses: `rescheduling`, `running`, `idle` or `terminated`. The beta endpoint `GET /anthropic/v1/sessions` can return only the sessions whose status is wanted. For a single status the filter is written once; for several, it is written once per status, and a session matching any of them is included. The filter is the query parameter `statuses[]`, with the brackets as part of its name.

```http
GET /anthropic/v1/sessions?statuses[]=rescheduling&statuses[]=terminated
```